**Accept the terms** is the step in end-customer zero data retention (ZDR) setup that can change data retention right away. With Legacy ZDR, accepting in the Verification Portal turns on access with ZDR to the Claude models the terms cover. That access spans every workspace without 30-day retention in the organizations serving end customers, the company's own customers. Read the guidance on separating eligible traffic beforehand. On Claude Models on Google Cloud (Google managed), accepting can also give ZDR to a whole linked project.